How technical should a first email to a stranger be? A sales development rep keeps asking, and her manager wants an answer per channel. The guideline-generation skill in Tribe AI's Brand Voice plugin for Claude Cowork builds a Tone-by-Context Matrix, which rates each context on formality, energy and technical depth and adds an example phrase. The skill illustrates it this way:

```markdown
| Context | Formality | Energy | Technical Depth | Example |
|---|---|---|---|---|
| Cold outreach | Medium | High | Low | "[example phrase]" |
| Enterprise proposal | High | Medium | High | "[example phrase]" |
| Social media | Low | High | Low | "[example phrase]" |
```

In these illustrative rows, cold outreach is moderately formal, energetic and light on technical depth, while an enterprise proposal is formal and technical. The matrix exists because the skill treats tone as something that flexes by context.